**Q: Pointing the Claude Security action at a branch is fine, isn't it? That way I always get the newest version.**

It is not fine. Pin the Claude Security GitHub Action to a release's full commit and never to a branch, because the action runs with `sudo`.

The plugin's page gives the latest commit. Put that commit after the `@` in each workflow that uses the action, replacing the placeholder here:

```yaml
      - id: claude-security
        uses: anthropics/claude-plugins-official/plugins/claude-security@{full-commit}
```

Pinning has a cost you should plan for: nothing warns you when a newer release comes out. To update, look up the current commit on the plugin's page yourself and change every workflow that references the action, such as both a pull request review workflow and a scheduled scan workflow.